Returning from a meeting, an editor finds a new reply from Claude in her project's main conversation, although she typed nothing. A fact-checking job had finished while she was away.

Claude Desktop on third-party (3P) does this in project chats, where Claude runs each piece of work as a thread. When a thread ends, or when a reminder the user set on a thread comes due, the app starts a turn in the project chat by itself. The project chat's permission mode decides whether Claude asks before starting another thread in that automatic turn. In **Auto**, the safety classifier decides. From version 20.12914.0, Claude also starts threads there without asking in **Manual** and **Accept edits**, unless an administrator sets `autoModeEnabled` to `false`. Each thread still asks for approvals as its own mode says.